**I'm writing my first `CLAUDE.md` for Claude Code. Should I start with a tour of the architecture and a map of all the folders?**

Skip that part. Describing architecture and file layout in `CLAUDE.md` was once common advice, but Claude reads the repo itself, so the tour repeats what it can already find.

Write down only what isn't in the repo. A deploy process that lives in someone's head is the kind of knowledge Claude can't get from the code alone. If a rule must hold with no exceptions, make it a hook or a deny rule instead, because Claude Code applies those directly, while a line in `CLAUDE.md` carries no guarantee.